**When does an agent stop in the Claude Cookbook's async multi-agent orchestration recipe, and what status does it end with?**

The Python `run_agent` loop checks `stop_reason` on each response:

```python
if resp.stop_reason == "end_turn":
    hub.status[name] = "done"
    return "".join(getattr(b, "text", "") for b in resp.content)
if resp.stop_reason != "tool_use":
    raise RuntimeError(f"unexpected stop_reason: {resp.stop_reason}")
```

On `end_turn`, the agent's status on the shared hub becomes "done" and its text is returned. On `tool_use`, the loop runs the tools and continues. Any other stop reason raises a `RuntimeError`. Any exception, that one included, marks the agent "crashed" and is re-raised. If the agent uses up `max_turns` (default 20), it is marked "done" and returns a notice, `f"[{name} hit max_turns={max_turns}]"`. A "done" status therefore covers both a normal finish and running out of turns.